**A first full inspection after building**

A nonprofit's lone developer has finished every part of her Claude Code plugin and has no colleague to review it. She wants a broad check before she tries it out.

Phase 6, Validation & Quality Check, of `/plugin-dev:create-plugin` begins with that check. The command, from the plugin-dev plugin, has Claude run the plugin-validator agent to validate the plugin comprehensively. The agent checks five areas:

- manifest
- structure
- naming
- components
- security

Claude reviews the validation report and moves on to repairs. It addresses any critical errors from validation. Warnings carry a condition: Claude fixes those that indicate real problems. The goal of the phase is to ensure the plugin meets quality standards and works correctly.